**How to check a Claude answer built on web search results**

When Claude, Anthropic's AI assistant, works with web search results, it combines what it finds into a synthesis and cites its sources. These steps help you confirm that the synthesis holds up.

**1. Go to the cited sources.** Review each source that Claude cites for the claims you care about. A synthesis may omit things, and the original website can contain important details or context that never made it into the answer.

**2. Judge the sources themselves.** The quality of Claude's response depends on the underlying material it references. As you read each original page, consider whether it is something you would be willing to rely on.

**3. Read around the claim.** Look at the text that surrounds the point Claude used. Checking the original content lets you spot information that might be misinterpreted once it is separated from its full context.

**4. Confirm any quotation.** Claude can display quotes that seem authoritative or persuasive yet are not grounded in fact, and it can write statements that look right but are badly mistaken. Look for the quoted wording in the original before you repeat it.

**5. Share what you noticed.** If the check leaves you with thoughts or suggestions about Claude, write to Anthropic at feedback@anthropic.com.